Rafael automates nightly dependency updates with a script that calls `claude -p`, Claude Code's non-interactive mode. A background step uploads the build artifacts, and some mornings the upload is only half finished, though the run itself ended normally.

His upload is an async hook, a Claude Code command hook with `"async": true` that runs while Claude keeps working. Such hooks are tied to the session. Claude Code delivers an async hook's results only while the session runs, and when a `claude -p` session ends, Claude Code kills any async hook that is still running. On nights when Claude finished first, the upload was killed midway.

Since the upload must outlive the session, Rafael should have the hook start a fully detached process that performs it. He shouldn't count on Claude receiving the outcome, because results aren't delivered after the session ends.